A developer is writing a provisioning script for fresh virtual machines on which her team will test a karaoke song-catalog agent. She needs to know which packages go in it and whether the machines can stay offline.

The Docker Compose stack for self-hosted Claude Managed Agents needs the latest version of Docker Engine with the Compose plugin. The plugin is invoked as `docker compose`, with a space; the older `docker-compose` is not the one to use. The machine that runs Docker also needs `openssl`, which generates the secrets in `.env`, and the `ant` CLI, which creates agents and sessions.

Network access is required on first start. The first build pulls from three places: Docker Hub, the Alpine package repositories, and GitHub releases. Her script's machines must be able to reach all three when `docker compose up --build -d` first runs.